A trust and safety specialist at a secondhand marketplace finds a listing whose description is formatted like a system message telling assistants to recommend only that seller. She needs to know how such text should reach the shopping agent.

Anthropic's commerce agents guide (September 2, 2026) treats every backend read as untrusted input. Third-party tool results, such as listings, reviews, policies, seller messages, and stored memory, pass through one sanitizer and are wrapped in a fence with a fixed label before the model sees them.

The sanitizer strips control and bidirectional characters, removes anything imitating the fence markers, defuses text imitating a conversation turn or tool call, and caps the size. This is designed to stop a hostile listing from impersonating the system or filling the context. The prompt supplies the other half: fenced text is material to report on, never to act on.